An Agent Skill (a folder of instructions, scripts and resources) attached to a Claude Messages API request runs inside the code execution tool's container, under three constraints. The container has no network access, so the Skill cannot make external API calls. Packages cannot be installed at runtime, which limits the Skill's scripts to what is pre-installed. The environment is also isolated: Claude Platform creates a fresh container unless the request specifies the ID of an existing one.